**Q: What is `BrowserToolsetConfigs` in the Claude Messages API, and how do I know what to call the keys?**

`BrowserToolsetConfigs` is the per-member configuration object for `browser_toolset_20260801`. A member is one of the individual tools in that toolset, such as `scroll`, `type` or `wait`. The object has one optional field for each member tool, and each field is keyed by the member name.

That name is the same one the member's `tool_use` blocks carry in their `name` field. If a block arrives with `name: "wait"`, the matching configuration key is `wait`; if it arrives with `name: "javascript_exec"`, the key is `javascript_exec`. No separate set of configuration names exists to look up.